A developer reading through Anthropic's k12-teacher-skills repository wants to trace the order in which a lesson's printable sheets get written, so that she can follow a test run step by step.

The `k12-lesson-differentiation` skill sets that order in `rendering/claude-artifact.md`. The lesson's Design canvas has canvas pages, and artboards that each represent one printed sheet. Claude writes the canvas's settings first, and they cover three things: the full list of artboards in order, the canvas pages (one per document, named for it), and which canvas page the canvas opens on.

Only then does Claude write the artboards. It does this in one batch per document, and each artboard goes on its document's canvas page. For a lesson with Group A, B and C worksheets, she should expect the settings first and then a separate batch for each worksheet.